A line with a routing for its current revision does not need a new CAD model unless the estimator wants a cross-check, yet it still needs the estimator's confirmation before anything is priced. That confirmation is Gate 3 at step 8, and it stays in place even when the modelling is dropped. The rule comes from the `rfq-to-quote` skill of Anthropic's Claude for Manufacturing plugin, which allows the design step (step 7) to be skipped for such a line but never step 8.